**Worked example: finding a Zoom meeting by topic, then changing it**

A user of the Zoom plugin, a partner-built Claude plugin in Anthropic's knowledge-work-plugins repository, wants to look back at a client onboarding meeting from early March 2026. The plugin's zoom-mcp skill handles this with what it calls a hybrid pattern, which combines Zoom MCP (the Zoom tools available over the Model Context Protocol) with the Zoom REST API. The skill's own example runs as follows:

```text
1. search_meetings
   q: "client onboarding"
   from: "2026-03-01"
   to: "2026-03-06"

2. get_meeting_assets
   meetingId: "MEETING_ID_OR_UUID"

3. If the user then wants to reschedule or delete the meeting,
   route to zoom-rest-api and perform the CRUD operation there.
```

In the first step, the MCP tool `search_meetings` receives the topic as the query `q`, along with `from` and `to` dates written as YYYY-MM-DD. The second step passes a meeting ID or UUID as `meetingId` to `get_meeting_assets`. Beginning this way matches the skill's rule that MCP goes first when the user starts with meeting content or recap intent.

Step three is conditional. A user who only wanted the recap never leaves Zoom MCP, because the skill calls for a handoff to REST only if the next action becomes a deterministic resource-management step. A follow-up request to reschedule or delete the meeting meets that condition, so Claude is directed to zoom-rest-api, the plugin's REST API skill, where the CRUD operation (CRUD meaning create, read, update, delete) is carried out.

The switch is needed because, as the skill's meeting-lifecycle example states, the current Zoom MCP surface exposes no deterministic meeting create, update, list or delete tools.